**Does the Claude API's `model` field take only one exact identifier per model, or are aliases OK too?**

Aliases work. You can put an alias such as `claude-opus-5-6` in the `model` field, or you can use an exact model ID from the models documentation:

```json
{ "model": "claude-opus-5-6" }
```

Either choice is the fix when a wrong model ID has caused a 404 Not Found, for example after a typo. A correct ID or alias can still return 404 if the model is not available to your organization, because the Claude API gives the same `not_found_error` for that case. Calling `GET /v1/models` shows which models your organization can use.